**Q: Which parts of `/claude-api latency-optimize` are negotiable and which aren't?**

Six ground rules are fixed, because they protect the result, and they apply however you choose to work. They cover things like proving wins with your eval plus a measurement, comparing timings within one run, and getting your yes before spending or committing.

The rest is yours to set for your Claude API project: which changes get looked at, how deep the work goes, how often it checks in, what form the answer takes and when it stops. Asking one question, trying one idea, requesting a list of options, wanting a link to the right page and running an unattended search are all intended uses.